After a reorganization, an operations analyst at an engineering firm holds a list of group IDs that had Claude Code configurations. She has been messaging team leads to ask which of those groups still exist.

Get RBAC Group Claude Code Managed Settings (`GET /v1/organizations/claude_code/managed_settings/rbac_groups/{rbac_group_id}`) answers this in its response. The `BetaClaudeCodeRBACGroupManagedSettings` object has a field `rbac_group_status`, a `BetaClaudeCodeRBACGroupStatus`, that tells whether the group is still one of the organization's RBAC Groups. Its `type` has three values:

- `active`: the group is still one of them.
- `deleted`: it is not.
- `unknown`: this cannot be checked right now.

```json
"rbac_group_status": {
  "type": "active"
}
```

She should not count `unknown` as deleted, because it only means the check is not possible at the moment. The Claude Code Managed Settings API is in beta, for Claude Enterprise organizations only, and needs `anthropic-beta: ce-claude-code-managed-settings-2026-10-06`.